The `retry-after` header is the first thing to read after a Claude API ramp limit 429, the error returned when token usage on a model grows too fast. Wait at least that many seconds before retrying. Next, hold traffic at a level where requests succeed, and raise it by at most one step per minute, a step being the allowed increase above recent peak usage. Start scheduled or bulk jobs at a low rate and spread their requests evenly.